**I'm fetching one increase request by ID and getting a 404, but I saved that ID from a real response last month. What's going on?**

Check whether the person who submitted it has left. In the Claude Enterprise Admin API, `GET /v1/organizations/spend_limit_increase_requests/{spend_limit_increase_request_id}` returns 404 in two cases: the request isn't found in your organization, or the requester is no longer a member. Otherwise it returns a single SpendLimitIncreaseRequest, a member's request for a higher spend limit. IDs start with `slir_`, and the key needs `read:spend_limits`.

```bash
curl "https://api.anthropic.com/v1/organizations/spend_limit_increase_requests/slir_01AbCdEfGhIjKlMnOpQrSt" \
  -H "x-api-key: $ANTHROPIC_ADMIN_KEY"
```

The API is in public beta for Enterprise organizations with usage credits enabled.